# Tuning the HTTP surface of a Claude apps gateway

A Claude apps gateway takes its whole configuration from one YAML file, conventionally `gateway.yaml`. Four optional top-level blocks in that file adjust how the gateway handles HTTP: `access_control`, `limits`, `timeouts`, and `rate_limits`. Most deployments can leave all four at their defaults. This passage covers the two blocks that govern request size and waiting time.

## Request size

The `limits` block has three keys, each with its own status code.

- `max_request_bytes` caps the inbound request body and defaults to 32 MiB. A larger request is answered with `413` before the gateway buffers the body. Raise the value when developers send large files or images.
- `max_request_header_bytes` is unset by default. The gateway already restricts a request's total headers to 256 KiB, and this key can only bring that ceiling down. Writing a number above 256 KiB changes nothing. A request whose headers exceed the limit receives `431`.
- `max_url_length` is also unset by default. Once you give it a value, a URL that is too long receives `414`.

## Waiting for the upstream

An upstream is the provider that the gateway sends inference to. The key `timeouts.upstream_ttfb_ms` sets the longest the gateway waits for that upstream's response headers, known as time to first byte, and its default is 120000. The timer covers only the start of the response: after the headers arrive, the body streams with no wall-clock cap.

The default has a condition attached. When you leave the key unset, 120000 applies to upstreams with `provider: anthropic`. On every other provider, the gateway waits as long as one hour for the response to begin.